**If a client puts a budget of "500" on a session, is that a hard stop for dynamic workflow runs on self-hosted Claude Managed Agents? And 500 of what?**

The amount is in cents, so "500" means $5, and a run can go past it. When the session reaches its budget, every agent that is running still finishes its current model request. A dynamic workflow (beta) is an agent-written script that starts many agents, so many requests may be in flight at that moment, and a run can end up spending several times a small budget.

Session budgets remain the way to limit cost: have your clients set one on each session whose agent has workflows. Letting fewer agents work at once makes the overrun smaller.